**Review comments on a proposal to automate Claude Platform API tracing setup**

The proposal: a provisioning tool creates a Claude Platform workspace for each new project and turns on OpenTelemetry API tracing for it. API tracing is set up by adding a telemetry destination. These are the reviewer's comments.

**On "an admin adds the destination in the Console afterwards."** The Console is a valid route, but it is one of two. A destination can also be added through the Admin API, Claude Platform's API for organization management, and that route suits a tool meant to run without manual steps.

**On the missing workspace step.** Selecting workspaces is part of setting up API tracing, and the proposal never mentions it. Please state which workspaces the tool selects.

**On "delete and recreate the destination for any change."** Destinations and their workspaces have create, list, update, delete and test requests. Consider update for changes, and add a test request to the flow. The tool's log should record `state` and `delivery_health`, which are among the response fields.

**On the request body sketch.** The field names look guessed. Take them from `https://platform.claude.com/docs/en/api/beta/organization/telemetry_destinations.md`, which describes every request field and the response fields. That reference is in the beta organization section of the API docs, and the proposal should say so.

**On project teardown.** The workspace operations are create, list and archive, plus management of each workspace's members (`https://platform.claude.com/docs/en/manage-claude/workspaces.md`). Write the teardown step as an archive.